An apartment-listing site has an in-house relay that takes requests in Amazon Bedrock's InvokeModel format, with the model name as part of the path. A developer wiring up a listing-cleanup agent drafts the address as plain `http://` and stops at the model name.

The matching setup on a self-hosted Claude Managed Agents server is the `gateway` provider with the `bedrock-invoke` format, and the draft breaks its rules. `inference.gateway.url` must be `https://`, must end in `/invoke`, and uses `{model}` to mark where the model ID goes:

```yaml
inference:
  provider: gateway
  gateway:
    url: "https://llm-gateway.example.com/v1/model/{model}/invoke"
    format: bedrock-invoke
    model_map:
      claude-opus-5-6: "us.anthropic.claude-opus-5-6"
      claude-sonnet-5: "us.anthropic.claude-sonnet-5"
```

Each `model_map` entry pairs the Claude API ID that an agent names with the quoted ID that the gateway expects. The gateway's key is configured separately, in a `credentials` block under `inference`.